A chief technology officer realizes he can't say which AI models are built into his company's software. In the same week, a developer nearly installs a library whose name was one letter off from the real one.

Two entries in Anthropic's "Powered by Claude" directory, a curated list of businesses that use Claude, match these worries. Snyk's AI Trust Platform provides an AI Bill of Materials (AI BoM), which gives visibility into models embedded in software. It also helps measure and mitigate novel risks like model jailbreaking through an AI model risk registry.

Socket addresses the lookalike library, known as a typosquatted package. Its malicious package detection combines LLM-based code analysis with the expertise of its internal research team to identify malicious code and typosquatted packages, continuously monitoring open-source software packages.